To test a Claude-powered trip planner, a developer copies the system prompt and model string out of the codebase, pastes them into a short script that calls the Claude API, and starts scoring the answers. It is quick, but the production app also retries failed calls, wires up flight-search tools and assembles the traveler's saved preferences into the context.

The claude-api skill's build-eval workflow warns against this shortcut. An eval runner, the script that feeds each test input to the app, should not reconstruct the Claude API call from the prompt and model string. The eval needs to exercise the app's retry logic, tool wiring, context assembly and whatever else sits between an input arriving and Claude being called. Her script skips all of it.

She points the runner at the planner's real entry point. Where that is unsafe to repeat, she can use test user IDs or a thin test-mode wrapper.